Among survey respondents asked about their agentic deployments, 97% expected increased efficiency gains over the next 12 months. That expectation is presented as consistent with a broader pattern, in which enterprises delegate work to AI and treat it as a workhorse inside their workflows, not necessarily as a thought partner. The survey figure and the conclusion both appear in the 2026 State of AI Agents Report, which bases the delegation pattern on Anthropic's 2025 Economic Index.